**Upgrading from Claude Opus 5 when the code forces a tool**

Code that forces a tool call works on Claude Opus 5 but gets a 400 error on Claude Opus 5.5 and 5.6. The fix starts with asking why the call was forced. If the aim was a particular tool, request it in a `user` message and check for a `tool_use` block, since the call isn't guaranteed. If it was schema-valid arguments, strict tool use provides them. If it was a JSON reply of fixed shape, structured outputs does the job. Each route leaves the Messages API's `tool_choice` at `auto`, which all models support and which allows thinking or explanation before a call.